A web designer meets a bakery owner who won't say what she can spend. The designer considers sending five packages, including a bare-bones one he privately thinks would turn out badly.

The pricing method in the proposal-builder skill of Anthropic's small-business plugin says two or three tiers work well when the customer's budget is unclear, and that more than three is paralysis. It says to anchor with the recommended option and to state which one it is and why in one line, because an unlabeled menu makes the customer do the owner's job.

It also says never to present an option the owner would not actually want to do. A cheap tier that produces a bad outcome damages the owner when the customer picks it. For the designer, that means dropping the bare-bones package and marking one of two or three as recommended.